**`defer_loading` affects the context window, not the request**

`defer_loading: true` decides which tool definitions Claude sees at the start of a Claude API call. It does not change what the developer sends. With tool search, the on-demand tool discovery feature for Claude 4.5 and later models, every tool's full definition still goes in the `tools` array on every request, deferred tools included. The API needs those definitions on the server for two jobs: running the search, and expanding `tool_reference` blocks, which point to discovered tools by name, into complete definitions.